**Q: I heard SEP-1319 restructured MCP requests. Do I have to update my client and server so they keep talking to each other?**

No changes are needed for existing, compliant clients and servers. SEP-1319, the Model Context Protocol (MCP) proposal created on 2025-08-08, refactors the specification document itself and intentionally keeps the on-the-wire format unchanged, which makes it fully backward-compatible. The JSON payloads come out identical, so an implementation compliant with the old specification structure stays compliant with the new one. The impact falls mainly on developers who read the specification and on tools that parse it to generate code or documentation. This covers SEP-1319 only; for protocol changes made after it became Final, consult the current specification and its changelog.